**Step one in my Claude Managed Agents script is "create an environment, save its ID." What's the Amazon Bedrock equivalent of that call?**

There isn't one. Claude Managed Agents on Amazon Bedrock (beta) has no environments API, so drop that step. When you create a session, you fill `environment_id` with an Amazon Resource Name (ARN) identifying the sandbox where that session's tools run. Which ARN depends on where you want the tools:

* **Your AWS account:** the ARN of your Amazon Bedrock AgentCore Runtime, or of one of its endpoints.
* **Your own machine:** the self-hosted environment ARN of your Amazon Bedrock project.

The field is spelled `environmentId` in the Java SDK, `environmentID` in PHP, and `EnvironmentID` in C# and Go.